**Claude's dependency mapping beyond the syllabus**

Claude's dependency mapping, triggered by asking which items depend on which, is not limited to academic courses. It applies to anything a person is putting in sequence. A training plan qualifies, as does an onboarding path or a reading list in which certain works build on earlier ones. In each case the question asks Claude for structure, and the resulting graph shows where the order has room to change.